Ingrid writes grant proposals for a wildlife charity. One proposal exists only as rough notes, and another has come back covered in reviewer comments and tracked changes. A reviewer has also asked where several of her claims came from.

Claude for Word is built for this kind of work. It is a sidebar in Microsoft Word for drafting, revising and restructuring the document that is open. Ingrid can turn her rough notes or an outline into a structured first draft in her team's template. In the reviewed proposal, Claude helps her work through the comments and tracked changes in place, and it can tighten a section or adjust its tone without her leaving the document.

For the reviewer's question, Claude for Word can pull context from source material she has connected, so that claims in the document trace back to where they came from.